**Q: Anthropic published a Claude Code managed settings file for regulated enterprises, so I can just paste it in as the recommended config, yes?**

Anthropic advises against treating it that way. The AI-native SDLC playbook (August 21, 2026) calls its regulated-enterprise example "a starting point to tailor, rather than a recommendation to copy." Managed settings are the configuration a platform team deploys via MDM or the admin console, which engineers cannot override. The playbook's reasoning is that every deny trades against capability, and the right balance depends on the data classification of the repo. To adapt the file, use the settings reference at code.claude.com/docs/en/settings, which documents every key, including the managed-only ones.